A platform engineer named Dele is drawing a diagram for his team showing how Claude Code finds its way around their services. He has sketched a box labeled "code index" and cannot work out what feeds it.

The box should come off the diagram, because Claude Code keeps no index of the whole codebase and no vector database of it. Two things belong there in its place: a system prompt, and a series of tools that Claude Code uses to navigate the codebase on command. One of those tools searches through the code, and Claude Code also reads files as it needs them. An accurate diagram therefore shows a question coming in, Claude Code calling its tools to search and read, and the context being gathered on the fly.